# Questions about languages in Claude Code voice dictation

**Which languages can I dictate in?**
Voice dictation in Claude Code supports 20, each with a code:

| Languages | Codes, in the same order |
| :- | :- |
| English, German, Dutch, Danish, Norwegian, Swedish | `en`, `de`, `nl`, `da`, `no`, `sv` |
| French, Spanish, Portuguese, Italian | `fr`, `es`, `pt`, `it` |
| Czech, Polish, Russian, Ukrainian | `cs`, `pl`, `ru`, `uk` |
| Greek, Turkish, Hindi, Indonesian | `el`, `tr`, `hi`, `id` |
| Japanese, Korean | `ja`, `ko` |

**What decides which one is used?**
The `language` setting does. It is shared: the value that determines the language Claude responds in also determines the language of dictation.

**What if I never set it?**
An empty `language` setting means English dictation in the Claude Code CLI. The Claude Code VS Code extension first tries VS Code's own `accessibility.voice.speechLanguage` setting, and English is the default after that.

**My language isn't in the table. What happens?**
You get a warning from `/voice`, the command that enables dictation, when you turn it on, and dictation falls back to English. Only dictation changes. Claude's text responses are unaffected.

**Does the three-word rule for automatic sending apply to Japanese?**
It does. In tap mode, where one tap of `Space` starts recording and a second tap stops it, Claude Code submits transcripts of three or more words and merely inserts shorter ones. Individual words are counted in Japanese transcripts as well.